Late on a Friday, a support lead at a ticketing company sees complaints pile up about failed payments. She has three things in mind: find out which engineer is on duty, open a formal record of the outage, and keep adding notes to it. Her company handles all of this in Grafana.

The Grafana MCP Server has a tool named for each step. This plugin, listed in the Claude marketplace on claude.com, is an MCP server that gives access to Grafana dashboards, datasources, alerting, and more. Among its tools, `get_current_oncall_users` matches her question about who is on call, `create_incident` matches opening the record, and `add_activity_to_incident` matches the later notes.

So the plugin's reach extends to incidents and on-call duty, beyond dashboards alone. Her team can add it through the "Add to Claude" link on the listing.